Seeing one's own golf game more clearly, and getting better in the areas that matter most, are the benefits promised from personalized coaching with a PGA of America Golf Professional. They are credited to the professional's expertise and to insight gained on the course. This is the case made in the Claude marketplace listing for PGA – Play Golf, the app tagged "Find a golf coach."